Saving a floor layout in Anthropic's claude-for-manufacturing plugin depends on the person typing a name or a role; the plugin may not fill this in from the account. If nothing is typed, the layout is not saved. What the person enters is stored together with the date, as in `plant manager, 2026-11-10`. The contract `floor-layout.md` keeps this value in the header line `Confirmed by`.